**Q: I keep seeing Python examples that create the Claude client with empty parentheses. Where does it get its credentials? Did someone forget the key?**

Nothing was forgotten. The Anthropic Python SDK client locates Claude API credentials by itself, and it recognizes two kinds: the `ANTHROPIC_API_KEY` environment variable, or a profile created by running `ant auth login`. Either one is enough.

If you keep the key in a `.env` file, load it with `python-dotenv` first, as the Claude Cookbook OpenTelemetry notebook does:

```python
import anthropic
from dotenv import load_dotenv

load_dotenv()
client = anthropic.Anthropic()
```